**Q: If my primary Claude model is down, can the backup pick up a conversation that starts with a compaction block?**

Yes, as long as the backup supports the beta. A `compaction` block from on-demand compaction on the Claude API (beta `compact-2026-09-04`) is accepted on any model that supports `compact-2026-09-04`, whichever model wrote it.

The thinking in the kept turns, the messages that follow the block, is a separate question. A thinking block's `signature` records the model that produced it, and it verifies only on a model that can read it. A thinking block that the current model can't read is dropped, and the request doesn't fail, so the backup may continue from the summary without that earlier reasoning.